The claude-code feature in anthropics/devcontainer-features, which installs the Claude Code CLI in a dev container, can attempt to install Node.js automatically. This auto-installation is best-effort, and it works on Debian/Ubuntu, Alpine, Fedora, RHEL and CentOS. When the feature installs Node.js itself, it uses a compatible LTS (long-term support) version, which is Node.js 18.x.